**Trigger testing in Agent Skills: the basic method**

Trigger testing checks whether the `description` in an Agent Skill's `SKILL.md` frontmatter leads an agent to use the skill. The procedure is to install the skill, run every eval query (a realistic prompt labeled as should-trigger or should-not-trigger) through the agent, and observe whether the agent invokes the skill. Before starting, confirm that the skill is registered and discoverable. Registration differs from one client to another and might involve a skills directory, a configuration file, or a CLI flag.